**Q: I'm writing code to parse the response when I fetch a memory store from the Claude API. What does the JSON look like?**

Anthropic's example 200 response for the beta Retrieve a Memory Store endpoint (`GET /v1/memory_stores/{memory_store_id}`) shows eight fields: `id`, `archived_at`, `created_at`, `description`, `metadata`, `name`, `type` and `updated_at`. The values below are placeholders, apart from `type`, which is `"memory_store"`:

```json
{
  "id": "id",
  "archived_at": "2019-12-27T18:11:19.117Z",
  "created_at": "2019-12-27T18:11:19.117Z",
  "description": "description",
  "metadata": {
    "foo": "string"
  },
  "name": "name",
  "type": "memory_store",
  "updated_at": "2019-12-27T18:11:19.117Z"
}
```

In this sample, `metadata` is an object with a string value, and the three timestamps are strings like `"2019-12-27T18:11:19.117Z"`. The body is a `BetaManagedAgentsMemoryStore` object, which describes a Claude Managed Agents memory store, a named container for agent memories.